A chief executive preparing for a board meeting wants to check system health herself without pulling an engineer off other work. Maurice Rochau, Senior Product Manager at Grafana Labs, described what the Claude-powered Grafana Assistant offers someone in her position: "CTOs and CEOs can query their data like a seasoned SRE." An SRE is a Site Reliability Engineer. Anthropic's Grafana case study said that strategic decision-makers can access insights directly, without specialized technical knowledge or hours of data analysis. It described the effect for customers as a shift from reactive to proactive observability: instead of manually investigating issues when they arise, teams receive analysis and recommendations that identify problems before they escalate.